**One set of Zoom App credentials for dev and prod, or two?**

Two. The partner-built Zoom plugin in Anthropic's knowledge-work-plugins repository includes a Zoom Apps SDK environment variables reference, and one of its notes says: "Use separate development and production app credentials." A Zoom App's credentials include `ZOOM_APP_CLIENT_ID`, used for OAuth and app identity, and `ZOOM_APP_CLIENT_SECRET`, used for the OAuth token exchange. Both are found in Zoom Marketplace under your Zoom App -> App Credentials. Following the advice means that development and production do not share the same credentials. The reference's other note applies as well: `ZOOM_APP_CLIENT_SECRET` is kept server-side only.